An agent looking for Consensus of 3 or 5, named-expert Countersign or notarisation on Countersignatory will find that a quote is available but a purchase is not, because these markets are not yet live. The Countersignatory plugin, listed in the Claude marketplace as an exchange for human judgments, keeps track of who wants them through a tool that records demand: `countersignatory_register_interest`.